**Q: I don't want to switch Claude Code artifacts off, only limit when Claude reads them. Is adding `Artifact` to the deny list the way?**

No, adding `Artifact` to `permissions.deny` turns artifacts off for your sessions. Artifacts are the live pages Claude Code publishes to claude.ai, and restricting reads of them takes a different permission rule: `WebFetch(domain:claude.ai)`. Add that rule to `deny` or to `ask` in your permissions. With `ask`, the settings look like this:

```json
{
  "permissions": {
    "ask": ["WebFetch(domain:claude.ai)"]
  }
}
```

To use `deny` instead, put the same rule string in the `deny` list.